**Q: How many eligibility flags does a customer's user profile carry on Claude Platform, one for Enterprise Frontier Safeguards and another for zero data retention?**

Just one. Enterprise Frontier Safeguards (EFS) and zero data retention (ZDR) are covered by the same eligibility mark on the customer's user profile. That matters when your platform ends EFS for someone, because the decision to remove the mark depends on what comes next for that customer. If you'll serve them with ZDR, leave the mark in place and only move their traffic off EFS. If you won't serve them with ZDR, move the traffic first and then remove the mark. Deleting the user profile removes the mark too, so a deletion affects ZDR eligibility as well.